# Decision guide: changing part of a Claude Tag bundle with the Rust SDK

In the Anthropic Rust SDK, the beta accessor `client.beta().organization().claude_tag().bundles()` leads to a bundle's sub-resources. The right call for a change depends on whether the sub-resource is addressed per bundle or per item.

**To read or change a bundle's plugins,** use `plugins()`. Its only methods are `retrieve(PluginRetrieveParams)`, a `GET`, and `update(PluginUpdateParams)`, a `POST`. Both go to `/v1/organizations/claude_tag/bundles/{bundle_id}/plugins` and return `BetaClaudeTagBundlePlugins`. The path names the bundle and carries no plugin ID.

**To read or change a bundle's repositories,** use `repositories()`, which follows the same pattern. `retrieve(RepositoryRetrieveParams)` sends `GET` and `update(RepositoryUpdateParams)` sends `POST` to `/v1/organizations/claude_tag/bundles/{bundle_id}/repositories`, and each returns `BetaClaudeTagBundleRepositories`. No repository ID appears in the path.

**To act on one credential,** use `credentials()`, which addresses the item at `/v1/organizations/claude_tag/bundles/{bundle_id}/credentials/{credential_id}`.

| Goal | Method | HTTP | Returns |
| --- | --- | --- | --- |
| Read | `retrieve(CredentialRetrieveParams)` | `GET` | `BetaClaudeTagBundleCredential` |
| Change | `update(CredentialUpdateParams)` | `POST` | `BetaClaudeTagBundleCredential` |
| Remove | `delete(CredentialDeleteParams)` | `DELETE` | `BetaClaudeTagDeletedBundleCredential` |

**To act on one domain,** use `domains()`, which addresses the item at `/v1/organizations/claude_tag/bundles/{bundle_id}/domains/{domain_id}`.

| Goal | Method | HTTP | Returns |
| --- | --- | --- | --- |
| Read | `retrieve(DomainRetrieveParams)` | `GET` | `BetaClaudeTagBundleDomain` |
| Change | `update(DomainUpdateParams)` | `POST` | `BetaClaudeTagBundleDomain` |
| Remove | `delete(DomainDeleteParams)` | `DELETE` | `BetaClaudeTagDeletedBundleDomain` |

The return types reflect the split. Plugins and repositories come back as plural types, while a credential or a domain comes back as a singular type, and deleting one returns a separate `Deleted` type.